Elif runs guided hikes and codes in Rust on the side. She sent a trailhead's coordinates to the weather service, expected temperatures, and got back a link.

That link is the first of two steps. The `get_forecast` tool in the Model Context Protocol (MCP) Rust weather server tutorial (revision 2026-07-28, `rmcp` crate), a function the LLM can call, first requests the points address to learn the forecast URL, then requests that URL:

```rust
let points_url = format!("{NWS_API_BASE}/points/{latitude},{longitude}");
// fetch points_url into points_data
let forecast_url = points_data.properties.forecast;
// fetch forecast_url into forecast_data
```

`NWS_API_BASE` is the weather service's base address. The tool keeps only the next 5 periods with `.take(5)`, formats each as text, and joins them with `"\n---\n"`. It ends with `dual_channel_result(text, &forecast)`, the tutorial's helper that builds a `CallToolResult` whose `content` is the text and whose `structured_content` is the `Forecast` (latitude, longitude and periods) as JSON.